`CS1061` is the compiler error that flags a wrong member name in code written against the Anthropic C# SDK for the Claude API. It appears within a few seconds and reads:

```
error CS1061: 'X' does not contain a definition for 'Y'
```

That speed makes compiling the better way to check an uncertain name. Write `Program.cs` with the names that `strings | grep` found in the SDK's DLL and build it, instead of running a `dotnet run` reflection probe, whose first compile is slow.